A classic-car restoration assistant lets hobbyists chat for weeks and post large photos as the work proceeds. One evening a user adds a single picture of a carburetor, and the Claude API rejects the request with an error about "many-image requests".

That one picture was the twenty-first in the conversation. Claude's stricter per-image dimension limit starts when a request contains more than 20 images, and every `image` block counts, including those resent from earlier turns. Images nested inside `tool_result` content count too, so a computer use loop that returns screenshots can cross the threshold in the same gradual way.

To stay under the limit on all platforms, the developer can resize each photo at upload so that neither dimension exceeds 3,000 px. Alternatively, the app can trim the history so that a request holds 20 or fewer image and document blocks.